**Q: Any way to list only the files tied to one session on the Claude API?**

Use the `scope_id` query parameter. On List Files (`GET /v1/files`) in the Claude API's beta Files API, `scope_id` filters the results so that only files associated with the specified scope come back. A scope is the context in which a file was created, such as a session, so a session ID is a value you can pass. In this request, `$SESSION_ID` holds that ID:

```bash
curl "https://api.anthropic.com/v1/files?scope_id=$SESSION_ID" \
    -H 'anthropic-version: 2026-10-21' \
    -H "Authorization: Bearer $ANTHROPIC_API_KEY"
```

File metadata in the response can include a `scope` object with `type` `"session"` and an `id` holding the ID of the scoping resource.